**Our chat app on the Claude API has modes that flip partway through a session. Right now I rewrite the `system` parameter on each flip, and I suspect that's wrecking my prompt cache. Is there a better way?**

Your suspicion is right: prompt caching is a prefix match, so changing bytes in the top-level `system` invalidates everything after the change. On models that support it, use a mid-conversation system message instead. Leave `system` alone and append an entry with the `system` role to `messages`:

```python
{"role": "system", "content": "Terse mode enabled - keep responses under 40 words."}
```

The cached prefix stays intact, and the instruction carries operator authority. This is the tool for operator instructions that show up mid-conversation, such as mode switches or injected state. Unsupported models return a 400.